`--dangerously-load-development-channels` is the Claude Code flag for testing a channel you are building, for example for a system that has no channel plugin yet. A channel is an MCP server that pushes events into a running session. During the research preview, `--channels` accepts only plugins on the effective allowlist, so a channel in development is passed to this flag in the `plugin:<name>@<marketplace>` or `server:<name>` form:

```
claude --dangerously-load-development-channels server:<name>
```

The flag works even though `claude --help` doesn't list it. When the `channelsEnabled` managed setting is off, it blocks this development flag along with all other channels.